Agent Skills, modules of instructions and resources that extend Claude, are supported on these 5-series models:

- Fable: `claude-fable-5-2`, `claude-fable-5-1`, `claude-fable-5`
- Mythos: `claude-mythos-5-2`, `claude-mythos-5-1`, `claude-mythos-5`
- Opus: `claude-opus-5-6`, `claude-opus-5-5`, `claude-opus-5`
- Sonnet: `claude-sonnet-5-6`, `claude-sonnet-5-5`, `claude-sonnet-5`
- Haiku: `claude-haiku-5-5`

That makes thirteen models in the 5 series. Outside that numbering, `claude-mythos-preview` supports Agent Skills as well.